**Get Review Case (beta Compliance API)**

Get Review Case is the endpoint of the Claude platform's beta Compliance API that reads one review case, meaning one case that Anthropic sent about flagged messages. It uses the GET method, and the case to read is identified by `case_id`, which fills the last segment of the path.

```
GET /v1/compliance/review/cases/{case_id}
```